Months ago, Jonas swapped the file at `~/.local/bin/claude` for his company's startup script so that Claude Code would run sandboxed. He is now moving to `CLAUDE_CODE_PROCESS_WRAPPER`, the variable in Claude Code v2.1.208 or later that names a corporate launcher, and plans to tidy the old workaround later.

He should restore the original symlink in the same change. If the replaced file stays, the first wrapped session starts the background service through both launchers at once. The installation is also left in an externally managed state: `/doctor` reports it, auto-update leaves the file in place, and cleanup of old versions stays disabled until the installer manages that path again.

Jonas can still cover the sessions he starts in a terminal. For those, he puts a script named `claude` in a directory earlier on `PATH` that runs the launcher with the real binary.